Three new capabilities headlined one of Anthropic's tooling announcements: prompts that can be shared with teammates for collaboration, support for the Claude 3.7 Sonnet model, and a control over how much budget goes to extended thinking (the model's visible, step-by-step thinking). All three were added to the redesigned Anthropic Console, with the prompt collaboration happening directly within it.